The compliance lead at a chain of physical therapy clinics has been asked to sign off on an AI helper in Slack, and he wants a short description of what a safe rollout involves. The product is Claude Tag, the Claude app that works in Slack channels. Anthropic's Business Associate Agreement does not cover it, so protected health information (PHI) must stay out of everything Claude can read.

The approach has three parts:

1. Limit Claude to channels approved as PHI-free, which needs an Enterprise plan.
2. Turn off direct messages, so Claude is reachable only in channels.
3. Connect only tools that never hold PHI.

Anthropic's guidance on this configuration is not legal advice. He should review the setup with the clinics' legal and compliance teams before anyone turns Claude on.